`helper`, `utils` and `tools` are vague names, the first of several pitfalls in naming Agent Skills for Claude. `documents`, `data` and `files` belong to a second category, names that are overly generic. A third pitfall concerns the collection as a whole: inconsistent naming patterns among its Skills. By comparison, a name such as `processing-pdfs` identifies both an activity and its object, and a set that also includes `testing-code` and `managing-databases` keeps to one pattern.